**I connected the wrong bucket in the Claude Console. Where do I remove it, and will that wipe the bucket in Google Cloud?**

The entry you see is a storage destination, Anthropic's record of your bucket for customer-owned storage in Enterprise Frontier Safeguards (beta). If it shows **Needs setup** or **Ready**, find it under **Storage destinations**, open its row menu, and select **Delete**.

Your bucket isn't wiped. Both the bucket and Anthropic's grants stay in your Google Cloud project after the delete. Act before any workspace uses it: once you save or create a workspace with the bucket selected, the storage destination can't be deleted.